Position counting in the prompt caching lookback window has a rule for tool blocks on the Claude API. The window is the set of at most 20 positions checked backward from a `cache_control` breakpoint. Within it, an unbroken run of `tool_use` blocks takes one position, and an unbroken run of `tool_result` blocks takes one position as well. As a result, a turn with many parallel tool calls does not by itself move the previous request's cache entry out of reach.